**Q: Scope check, please: what can Anthropic's Rate Limits API read, and what can it change?**

For reading, it covers two levels: the rate limits configured for your organization and those configured for the organization's workspaces. The data matches what the Rate limits page in the Claude Console displays, so a script and a person looking at the Console see the same information.

For writing, the API deals with workspace limits. You can set a workspace's rate limits and clear them again from code, which lets provisioning automation manage them instead of someone editing each workspace in the Console. These endpoints are part of the Admin API and need Admin API credentials; a key scoped to a single workspace doesn't work.